A dermatology startup's marketing intern builds a blog-idea generator with the same Claude API organization that powers the patient-facing product. Some of the generator's requests come back with `400` errors, although it handles no patient data at all.

HIPAA readiness is enforced at the organization level, so it reaches every workload in that organization, and non-HIPAA workloads might get these errors. One documented case is the `thinking-display-titles-2026-12-01` beta header, which returns a 400 error for a HIPAA-enabled organization. The remedy is a separate organization for workloads that don't require HIPAA readiness, such as the blog tool.

The patient-facing team should not read the errors as a complete safety net. A non-eligible feature remains outside HIPAA readiness even when its request succeeds; requests with the browser use tool, for example, are not blocked. Protected health information (PHI) must not go through such features.